**Q: Our network sends traffic through a proxy, but I'd like Claude Code to reach a few hosts directly. I'd also like its Bash tool to stop using a login shell. Are there settings for either?**

Each has an environment variable. Claude Code 1.0.93 added support for `NO_PROXY`, which bypasses the proxy for the hostnames and IPs you specify. Claude Code 1.0.124 added `CLAUDE_BASH_NO_LOGIN`, which skips the login shell for BashTool when set to 1 or true:

```bash
CLAUDE_BASH_NO_LOGIN=1
```

If you work on Windows, version 1.0.93 also added an alt + v shortcut for pasting images from the clipboard.